**Q: How do I get Claude Cowork's account summaries to read like the ones I write, and how do I know which parts to double-check?**

For the style, drop an example you like into the working folder, the folder on your machine that you pointed Claude Cowork at. Cowork matches that example's structure and voice. For the review, add this phrase to your prompt:

```
flag anything you're not confident about
```

The flags tell you where to look first when you go through the draft. The two practices address different things: the example shapes how the draft reads, and the added phrase directs your checking.